Testers of Haruto's hiking connector keep complaining that every tap on a trail card makes Claude ask whether they really want to open the page. His MCP server opens those pages with the `ui/open-link` capability, which opens URLs in the user's browser or native apps.

The fix is the allowed link URIs list, which he provides with his Claude Connectors Directory submission. It names the link targets his server will request, and Claude uses it to suppress the **Open external link** confirmation prompt for those declared destinations. A link to any other web destination still opens, but the user must confirm first.

The list is optional. If Haruto leaves it out, users see the prompt each time the connector opens a web link. He can list only origins and schemes that his own organization owns.